**Asked Claude Code for pages 10–20 of a PDF, got "pdftoppm is not installed." Fix?**

When Claude reads a page range from a PDF with Claude Code's Read tool, the pages are rendered by `pdftoppm`, so the read can fail when that program is missing. Install poppler-utils with whichever of these commands fits your system:

```bash
brew install poppler
```

```bash
apt-get install poppler-utils
```

On other platforms, install a poppler build that places `pdftoppm` on your `PATH`. With the program available, ask Claude to read the page range again.